An organization that wants the Claude Desktop app to run inference, and be billed, through a provider of its own choosing can point the app at Amazon Bedrock or Amazon Bedrock Mantle, Microsoft Foundry, Google Cloud's Agent Platform, Claude Platform on AWS, or Claude Models on Google Cloud (Anthropic managed). A compatible LLM gateway run by the organization also works, and so does the Anthropic API directly. All model inference then flows through the configured provider. This deployment mode is called Claude Desktop on third-party, abbreviated Claude Desktop on 3P.